**What does a Project in Claude actually do that a regular chat doesn't?**

A Project carries context from one conversation to the next. Uploaded files, previous work and ongoing decisions are maintained across all conversations within that Project, through Project Knowledge and Memory. A Project therefore acts as a persistent workspace instead of an isolated chat. The shared context applies to conversations inside that particular Project, so start related conversations there when you want Claude to draw on the same files and earlier decisions.